**How many grade-and-revise rounds does a Claude Managed Agents outcome get? I'd like to set 50 for a hard report.**

Fifty is over the limit. The `max_iterations` field on the `user.define_outcome` event has a maximum of 20. The field is optional, and omitting it gives you the default of 3. An outcome is the kickoff in which the harness grades each iteration against your rubric and the agent revises. To request the maximum with the Python SDK:

```python
client.beta.sessions.events.send(
    session_id=session.id,
    events=[
        {
            "type": "user.define_outcome",
            "description": "Write a competitor-pricing report as report.md",
            "rubric": {"type": "text", "content": "- Every claim cites a source URL"},
            "max_iterations": 20,
        }
    ],
)
```